**Worked example: reading two External Storage objects from the Claude API**

In the Claude API's beta External Storage feature, an object of type `external_storage` stands for a bucket in the organization's own cloud account, and Anthropic writes inference data to it from every Workspace it is attached to. An administrator is examining selected fields from two such objects.

```json
{
  "type": "external_storage",
  "user_profile_id": "uprof_01SDCCSbTxrXDpWc1phhtcfK",
  "setup_template_version": null,
  "status": {"type": "pending_configuration"}
}
```

The first object is a newly registered S3 bucket. Its `setup_template_version` is null because the storage hasn't been activated. That field names the version of Anthropic's setup template whose IAM role names were found in use at activation, and it is also null for storage that isn't on S3. The `user_profile_id` was supplied at creation and is permanent. Only Workspaces with that profile can have the storage attached, and the bucket's setup must name `uprof_01SDCCSbTxrXDpWc1phhtcfK` too.

```json
{
  "type": "external_storage",
  "user_profile_id": null,
  "status": {
    "type": "draining",
    "healthy": true,
    "last_checked_at": "2024-10-30T23:58:27.427722Z",
    "removal_started": true
  }
}
```

The second object is bound to no user profile, and its `draining` status shows that no Workspace has it attached. With `removal_started` at its default of false, a Workspace could attach it again. Here the field is true, so a delete has already started removing the storage. That step is irreversible and rules out attachment to any Workspace. To complete the removal, the administrator sends another delete.